**I learned Claude's thinking feature back when you set `budget_tokens`. Is "adaptive thinking" just a new name for that?**

They are two separate modes. What you remember is extended thinking, the manual mode on earlier Claude models in which you specify `budget_tokens` yourself.

Adaptive thinking hands that decision to the model: it determines how much to think, and you steer it with the effort parameter. Effort is the control for thinking depth, latency and cost, and you choose a level for each workload, so two jobs in the same application can use different levels.

Claude Sonnet 5.5, for example, uses adaptive thinking and has a default effort of `high` on the Claude API. Claude Sonnet 5.6 is adaptive as well, with a `medium` default.